`web_fetch_20250910` is the basic version of Claude Platform's web fetch tool. It retrieves webpages and PDFs without dynamic filtering, the capability in which Claude runs code to trim content before it enters context; the other three versions have that capability. On Microsoft Foundry, deployments hosted on Azure support this version alone, while deployments hosted on Anthropic support all versions. Its tool entry in Python:

```python
tools=[{"type": "web_fetch_20250910", "name": "web_fetch"}]
```